Adding a GitHub Enterprise Server marketplace from claude.ai user settings depends on your own GitHub Enterprise account being connected to Claude. If you want to use that plugin marketplace on claude.ai without making the connection, there is another route on Team and Enterprise plans, where GitHub Enterprise Server is supported: ask an Owner of your Claude organization to add the marketplace in the organization plugin settings.